To avoid 400 errors from edited history on Claude Sonnet 5.6, audit Messages API code ahead of the switch. Look for places that modify earlier turns and substitute an approach that needs no edit, which is possible for changing instructions or tools. An MCP server whose tool list can vary needs that list pinned. Applications that leave history management to a product like the Claude Agent SDK may need no work. The goal of these steps is a conversation that is append-only.